For a clickable prototype whose markup lines up with what engineering actually ships, Claude Cowork needs the team's design-system package, and the GitHub connector is what pulls it in. To base the prototype on the real library as designers published it, Cowork reads the published components and variables through the Figma connector. Users add each of these links to outside tools from Customize → Connectors in Cowork and keep control of permissions.